`memory_store` resources work on self-hosted Claude Managed Agents environments, and no other session resource type does. A memory store (public beta) is a workspace-scoped collection of small text documents that persists from one session to the next. It is attached by listing it in `resources[]` when the session is created, exactly as on a cloud environment. One exception applies: memory stores are not available on self-hosted environments on Claude Platform on AWS or Claude Models on Google Cloud (Anthropic managed).